Claude Platform on AWS has the same vision (image input) availability as the Claude API, and the two appear in one shared table. Both the Messages API and Claude Managed Agents are Available there for all Claude models, with no footnoted restrictions. It should not be confused with Amazon Bedrock, another way to reach Claude on AWS, which supports vision for all models too but limits image sources to base64-encoded data.